Late one evening, a teacher building a quiz that appears inside Claude Desktop corrects a misspelled button label. She restarts her server, asks for the quiz again, and the old spelling is still on the button.

Her quiz is an MCP-app widget, an interactive UI that an MCP server provides and the host renders inline in chat. The iframe sandbox reference of the `build-mcp-app` skill, in Anthropic's `mcp-server-dev` plugin, lists this symptom: widget edits don't appear after a server restart. The root cause is that the host caches UI resources, so restarting the server alone can leave the old version on screen. The remedy is to fully quit the host application, with ⌘Q or Alt+F4, and then relaunch it so that the edited label appears.